An invoice-processing service logs everything from its session's main event stream. One day a helper agent's report mentions a blocked tool call, yet the log shows no trace of it, and the developer suspects dropped events.

Nothing was dropped. In a Claude Managed Agents (beta) multiagent session, each subagent has its own thread, an isolated event stream. Calls that need the client, such as one paused for approval, are cross-posted, meaning that they also show up on the primary thread. A call that the server denies under the `auto` permission policy is handled differently: it is never cross-posted. The call's event and its error tool result exist only on that subagent's thread stream, and the subagent carries on running.

To record these denials, the developer must read the subagent's own thread stream; watching the primary thread alone misses them.